**Same sticker price, smaller invoice**

An airline-crew training bot resends one long procedures manual with nearly every question, reusing it through prompt caching. In a trial, the developer swaps Claude Sonnet 5 for Claude Sonnet 5.6 and notices that the reused text costs half as much, although both models charge $2 per million input tokens.

The price of a cache read, meaning reuse of already cached prompt content, is a percentage of base input, and the percentage varies by model:

- 10%: Claude Sonnet 5
- 5%: Claude Sonnet 5.6, Sonnet 5.5, Opus 5.6, and Opus 5.5
- 2.5%: Claude Fable 5.2, Fable 5.1, Mythos 5.2, and Mythos 5.1

On a $2 base, that is $0.20 per million tokens on Claude Sonnet 5 and $0.10 on Claude Sonnet 5.6. At 300 million cached tokens read a month, the line item drops from $60 to $30.